**An agent that hands work to its own copies as well as a specialist**

Delegation in Claude Managed Agents isn't limited to other agents. An agent configured through the Anthropic Terraform provider can list itself among the agents it delegates to. In the example, the first entry names a separate researcher agent, and the second allows delegation to copies of the agent being defined:

```hcl
multiagent = { multiagent_20261001 = {
  subagents = { enabled = { predefined_agents = [
    { agent = { id = anthropic_beta_agent.researcher.id, version = anthropic_beta_agent.researcher.version } },
    { self = {} }
  ] } }
} }
```

The `{ self = {} }` entry in `predefined_agents` is what grants that ability.